Anthropic's Claude Platform case study on Copy.ai, a go-to-market AI platform that uses Claude to help marketing teams generate content, listed four results. It reported a 4x increase in content output and a 75% reduction in content creation costs. It also stated that 40% of content generation was powered by Claude and that brand voice consistency across content had improved.